**Could someone paste a sample success response for deleting a resource from a Claude Managed Agents session? I need it for a mock in my tests.**

A successful call to the Claude API's beta Delete Session Resource endpoint (`DELETE /v1/sessions/{session_id}/resources/{resource_id}`) returns status 200 with a body like this:

```json
{
  "id": "sesrsc_011CZkZBJq5dWxk9fVLNcPht",
  "session_resource_id": "sesrsc_011CZkZBJq5dWxk9fVLNcPht",
  "type": "session_resource_deleted"
}
```

The ID in this sample begins with the prefix `sesrsc_`. For a realistic mock, keep `id` and `session_resource_id` equal, since they always match, and keep `type` set to `"session_resource_deleted"`. Write your assertions against `session_resource_id`, because `id` is deprecated.